# Design note: embedding indexes for a Claude engineering assistant

**Context.** The assistant answers engineers' questions from three collections: long design documents, recorded demos with screenshots, and source code. Embeddings, vectors that capture meaning for similarity search, come from Voyage AI by MongoDB.

**Models.** The design documents need retrieval at both the chunk level and the document level, which is the job of `voyage-context-4`. The demos mix text, images, and video, so they go to `voyage-multimodal-3.5`. Source code is embedded with `voyage-code-4`, which is optimized for code retrieval and agentic coding.

**Precision of the code index.** We leave `output_dtype`, the parameter that selects the numeric format, at its default of `float`. Each vector is then a list of 4-byte, 32-bit single-precision floating-point numbers. No other output type offers higher precision or retrieval accuracy.

**Size of the code index.** The code collection is the largest, so we reduce its dimension count. `voyage-code-4` returns 1024 dimensions unless told otherwise, and it also supports 256, 512, and 2048. Like other Voyage AI models with several output dimensions, it generates Matryoshka embeddings, meaning that a single vector holds coarse-to-fine representations. Because this index is new, we ask the API for short vectors at creation time through `output_dimension`. With the `voyageai` Python package:

```python
import voyageai

vo = voyageai.Client()

snippets = ["def add(a, b): return a + b", "def sub(a, b): return a - b"]

code_embds = vo.embed(
    snippets,
    model="voyage-code-4",
    input_type="document",
    output_dimension=256,
).embeddings
```

At four bytes per value, a 256-dimensional vector holds 1024 bytes of data, compared with 4096 bytes at the default dimension.